"Just call it test for now and we'll rename it," suggests a developer at a cosmetics brand. He is waiting for the Owner to create the claude.ai side of a link to the product-formulation MCP server.

That plan won't work for an MCP tunnel in Claude Enterprise, because the tunnel's name can't be changed later. After the organization has access to MCP tunnels, the Owner (Owner or Primary Owner) goes to **Organization settings > Tunnels** in claude.ai, clicks **Create tunnel**, and enters a name the team is willing to keep.

Two values then identify the tunnel for the deployment, and the Owner copies both:

- the **Tunnel ID**, which starts with `tnl_`
- the **Domain**, which looks like `abc123.tunnel.anthropic.com`

The developer needs the ID and the domain to deploy the tunnel stack with Docker Compose on the Linux host.